What data leaves a user's Azure environment when Claude is used in Microsoft Foundry is controlled by the scoping of the MCP connector, the integration that an agent uses to call an external tool. A related practical question is which setup checks get the MCP connector, tool search, web search, web fetch, and structured outputs all running correctly on the first attempt. The claim about scoping and the checks for the five tools both come from an on-demand webinar on claude.com named "Claude in Microsoft Foundry: Tool Integrations in Practice."